Table 5, Comparable Companies, in Task 5 (Report Assembly) of the initiating-coverage skill comes with a check marked CRITICAL. The skill is part of the equity-research plugin in Anthropic's anthropics/financial-services repository. Claude is told to read the `Comparable Companies` tab, which Task 3 (the valuation analysis) added to the financial model workbook, and to verify that five statistical summary rows sit at the bottom: Maximum, 75th Percentile, Median, 25th Percentile and Minimum. If the statistical summary is missing, the instruction is to report an ERROR.